**Q: I assumed Anthropic's Valuation reviewer agent only compares a valuation with comps. Does it check anything beyond that?**

Comparables are one of three reference points. Valuation reviewer checks valuations against comparables, against methodology, and against the firm's review standards. It belongs to the finance and operations group of Anthropic's ten pre-built finance agent reference architectures, which are templates that package the skills, tools, and data connections a specific workflow needs. Firms can customize the template to their own modeling standards, data sources, and review steps. Valuation reviewer can run as a plugin in Claude Cowork and the Microsoft 365 add-ins, or via Claude Managed Agents in the Claude Platform.